**The model ID prompt at Claude for M365 sign-in**

The model ID prompt asks a user of the Claude for M365 Office add-ins to enter a model ID during sign-in. On an LLM gateway using `gateway_api_format: anthropic`, the add-in usually shows it in two situations. One is a `GET /v1/models` response that lists no Claude models. The other is a gateway that refuses, or does not answer, the test requests sent to the listed models. The prompt is unavailable if `GET /v1/models` itself fails, because sign-in then stops with an error.